**Why a scheduled run skipped a web page**

A run that finished without reading a page, and without asking you, may have met a link that needed approval. Claude has no way to ask when a Cowork scheduled task starts on its schedule, whether or not you are at the computer, so it leaves the link unfetched and carries on. Skip all approvals mode is the exception. The fix is to put the page's full address in the task's prompt. This is the latest Claude Desktop's behavior for tasks on your computer; older versions, cloud tasks and own-model-provider deployments may differ.